A developer who wants a Sonnet model with a 1M token context window and a 128k maximum on output tokens can request `claude-sonnet-5`, the ID of Claude Sonnet 5. The standard rate is $2 / $10 USD per million tokens (MTok). Anthropic announced that rate as introductory pricing at the June 30, 2026 release, then kept it as the regular price from August 10, 2026.